# Worked example: validating a judge and handing it over

Suppose a team using the Claude Code Migration Kit has run most of `prompts/00b-judge-setup.md` and now has a draft judge, the harness that compares original code with its port. The harness is not yet trusted. The kit's history gives a reason: Runs 1–3 built their judge late, inside Step 6, and Run 1's referee shipped two comparator bugs before it could be trusted. The 00b prompt is itself labeled "Designed, not yet dogfooded," so its output counts as a draft to debug.

**First run: the unmodified original.** Imagine one check fails. The original passes its own spec by definition, so Claude treats the failure as a bug in the judge. The target is a clean N/N.

**Second run: deliberately broken originals.** Claude mutates a handful of behaviors by hand.

| Mutation | Required judge result |
|---|---|
| Flip a comparison | Fail |
| Drop an error path | Fail |
| Change an output format | Fail |

The report lists one caught failure per injected mutation. In the prompt's words, a judge that doesn't catch breakage is "a green light wired to nothing."

**Handover.** Claude stops and shows the user the harness, the counts of portable and internal-bound tests (those usable through an external call, and those tied to old-language internals), the reviewer findings and both validation runs. Step 1 waits until the user signs off that the judge is real.

**Cost entry.** Claude also appends one timestamped line to `migration/cost-log.tsv`, in plain tab-separated values with no `key=` prefixes. The prompt's sample row, whose step number and values vary from run to run, is:

```
3	2026-06-11T14:02Z	21	2035336	35	claude-sonnet-4-6
```

Real values go in where they are available, and `unknown` where they are not.